**Are the numbers in that Claude Code Productivity Report on Anthropic's GitHub from a real team? The 17% commit velocity gain caught my eye.**

No. The file sample-report-output.md in the repository anthropics/claude-code-monitoring-guide is a sample, and its note at the top says so: "This is a sample report generated by Claude Code using the Linear MCP integration and telemetry metrics." The 17% improvement in commit velocity, the $103.45 weekly cost and tickets such as KAS-10 ("Fix authentication timeout bug") are sample data, not measured results. The document shows what a report produced by Claude Code from Linear issue data and telemetry looks like, so its figures shouldn't be cited as evidence of Claude Code's effect on productivity.